Permit and license filings are public and dated, and the act of filing is itself a buying signal. Those three qualities are why Anthropic's lead-finder skill, in the Small Business plugin, rates them the most underrated place to find leads in the trades. For trades and construction searches done by web research, the skill's industry table names permit filings alongside contractor license databases and the rosters of builder associations.